**`TicketingEngine`**

`TicketingEngine`, defined in `api/ticketing.py` of the entertainment example (ACME Tickets) in anthropics/commerce-agents, is shared by the storefront backend and the merchant backend. Its `remaining()` method gives capacity less the tickets that are sold, held and offered. Holds expire after `HOLD_TTL_S`, returned tickets become waitlist offers, and transfers stay cancellable. The engine charges nothing.